**Which inbound port do I need to open so Anthropic can reach my self-hosted Managed Agents sandbox?**

None. Connectivity for a Claude Managed Agents self-hosted sandbox (`config.type: "self_hosted"`) is outbound-only, and Anthropic never dials into your network.

The direction is the reverse of what you're picturing. You run a worker, the process that picks up work and executes tools on your infrastructure, and that worker long-polls Anthropic's work queue. Every connection starts from your side, so the worker needs to be able to reach Anthropic, not the other way around. You can start one with the SDK's `EnvironmentWorker.run()` or with the CLI command `ant beta:worker poll`.